A property developer presents a plan to his lender, who asks what happens in a very bad year and whether several problems could arrive together. His figures cover only the expected case.

The `creating-financial-models` skill, a custom skill for Claude in Anthropic's claude-cookbooks repository, names five risk management practices that it applies to financial models:

- Identify and quantify key risks
- Use probability-weighted scenarios
- Stress test extreme cases
- Consider correlation effects
- Provide confidence intervals

The lender's very bad year is a matter for stress testing extreme cases. Problems arriving together are correlation effects, meaning the links between variables. The remaining practices put numbers on the key risks, weight the scenarios by probability, and present results with confidence intervals. Real estate developments are among the project finance models that the skill supports.